**`metadata` in Update User Profile**

`metadata` is an optional body parameter of the Claude API's beta Update User Profile endpoint, `POST /v1/user_profiles/{user_profile_id}`. It is a map of string key-value pairs that gets merged into the metadata already stored on the profile. A key in the request overwrites the existing value, and a key absent from the request is left unchanged. Setting a key's value to an empty string removes that key. This body, with example key names, sets `plan` and removes `region`:

```json
{
  "metadata": {
    "plan": "team",
    "region": ""
  }
}
```